Scheduling a meeting or prioritizing proposals needs only the WG (working group) Leads, acting autonomously. Triaging or closing an in-scope SEP, the format used to bring solutions to Core Maintainers, is also the Leads' call, provided they document the rationale. In-scope technical design takes WG consensus, while WG Member sponsors approve WG Members. These are the decision rights of the Transports Working Group in the Model Context Protocol (MCP).